**Q: Team plan. Does Anthropic train on the code we send through Claude Code?**

No, not unless your organization has chosen to provide it. Anthropic does not train generative models on code or prompts sent to Claude Code under commercial terms. That policy covers commercial users: Team and Enterprise plans, the API, third-party platforms, and Claude Gov.

The one exception is a customer who decides to provide data to Anthropic for model improvement. An example is the Development Partner Program, an explicit opt-in under which Anthropic may train on the materials you provide. Consumer accounts (Free, Pro, Max, and Ultra) work differently: their data, including Claude Code usage, is used for training when the account's model improvement setting is on.